**`enabled` and `permission_policy` in `tools.memory_toolset_20261030.configs`**

`enabled` and `permission_policy` are optional attributes of a `tools.memory_toolset_20261030.configs` entry in `anthropic_beta_bedrock_agent`, the Anthropic Terraform provider's resource for a Managed Agents agent on Amazon Bedrock. The Boolean `enabled` says whether the memory tool is enabled and available to Claude, and `permission_policy` sets the permission policy for it. Both override the memory toolset's `default_config` setting for that tool.

```terraform
configs = [{
  name              = "memory_write"
  enabled           = true
  permission_policy = { always_ask = {} }
}]
```